The head of a mid-sized consultancy reads that a much larger rival has reached the highest level among Anthropic's partners. He wonders what that level is called and how many trained people a firm needs to get there.

The highest level of the Claude Partner Network is named Global Premier, and it requires 1,000 certified practitioners. Bain & Company is an example of a firm at that tier: on August 25, 2026, Bain and Anthropic announced that Bain was joining the Claude Partner Network as a Global Premier partner. For the consultancy head, the number to compare with his own firm's count of certified practitioners is 1,000. Anthropic directs anyone who wants to learn more about working with its partners to the Claude Partner Network.